**Q: One agent in my Claude Managed Agents workflow run gave a thin result. Can the main agent message it again, like a subagent?**

No. The agent can't send follow-up messages to the threads of a workflow run, and the server archives each of those threads by the end of the run. Follow-ups are a subagent feature, since a subagent's thread lasts until you archive it.

A dynamic workflow in Claude Managed Agents (beta) is a program that the agent writes to orchestrate other agents. Context and results move programmatically from one agent to the next, without Claude's direct involvement. The benefit is a free main session thread, which can keep talking with the user and report progress on one or several running workflows.